`max` is the highest effort level in the Claude API, where effort controls how many tokens Claude spends on a response. It costs much more than the other levels. In Anthropic's three-run sweep on Claude Opus 5.5, `max` used about 5–10 times the output tokens of `xhigh`, the next level down. Anthropic advises using `max` only where a gain has been measured.